**Q: Webhook-only backend for Claude Managed Agents. Is that enough once async tools are enabled?**

No. Async tools let the agent continue while calls run, and the session remains `running` while any other work can proceed. The `session.status_idled` webhook might therefore never come for a call that is waiting on your backend, and a handler that depends on it alone would not learn about that call.

A webhook-based client has to add one of two things. It can keep an event stream open for the session, or it can also list the events of sessions whose status is `running`. Either route exposes the tool-use events, so your backend can answer each call without relying on an idle notification.